During cleanup of a dog-walking service's scheduling agent, a teammate proposes trimming the repeat requests: send the action definitions once at the start, then pass only the newest result.

Anthropic's tool-using agent tutorial for the Claude API doesn't shorten its later calls. In its agentic loops, which keep running tools until Claude stops asking for them, the opening request and every request inside the `while` loop send the same four arguments. `tools` is the array of tool definitions, and `messages` is the running history. In the Python SDK:

```python
import anthropic

client = anthropic.Anthropic()

response = client.messages.create(
    model="claude-opus-5-6",
    max_tokens=1024,
    tools=tools,
    messages=messages,
)
```

What differs between calls is the content of `messages`, which gains Claude's reply and the tool results on each pass, so every request includes the complete prior context. The tutorial's single-tool loop also repeats `tool_choice={"type": "auto", "disable_parallel_tool_use": True}` on each call.